**Q: My client has auto-resume set globally, but one endpoint needs a different limit and another shouldn't resume at all. Do I need three clients?**

One client is enough. In the Anthropic TypeScript SDK, you can adjust `betaAutoResumeMiddleware`, the beta middleware that finishes turns that stop early, on a per-call basis.

For a different limit, create another instance, such as `betaAutoResumeMiddleware({ maxResumes: 1 })`, and pass it in the `middleware` request option of that call. When several instances are present, the last one wins.

For the endpoint that shouldn't resume, pass `resumption: { type: 'disabled' }` on the call. That turns auto-resume off for that call only.